Creating Anthropic's service principal in your Microsoft Entra tenant takes an account that is an Application Administrator or a Cloud Application Administrator, or that holds a custom role with equivalent rights. Two more abilities are needed on the Azure key vault: making keys and assigning RBAC roles. Together these are the Azure access requirements for configuring customer-managed encryption keys (CMEK) for Claude Platform or Claude Enterprise with Azure Key Vault.